A developer checking which Bedrock platform lists a Claude model for classifier refusals (Messages API responses that end with `stop_reason` set to `refusal`) finds five models that sit on just one of the two lists. For Claude Mythos 5, the platform is Amazon Bedrock, not its bedrock-runtime variant. For Claude Opus 5.6, Claude Sonnet 5.6, Claude Fable 5.2 and Claude Mythos 5.2, the platform is Amazon Bedrock (bedrock-runtime).